**My layout bug only appears on small phones. How do I get Claude Code Desktop to test on an iPhone SE instead of whatever it launched on?**

Name the device in your request. For example:

```text
run it on the iPhone SE simulator
```

Claude then targets that simulated device when it builds and launches your app. This works because the iOS Simulator pane in Claude Code Desktop, the public beta macOS feature that streams Apple's iOS Simulator beside your conversation, shows whichever device the app actually launched in. Once Claude launches the app on the iPhone SE simulator, that's the screen you see in the pane.